A three-person startup has just signed up for Elastic's hosted service. Tomás, the founder, has an empty account, a command-line tool that is not yet pointed at it, and two colleagues waiting for access.

The cloud-onboarding skill in the Elastic plugin for Claude is built to onboard an Elastic Cloud organization. It works through the setup in order. First it configures the Cloud context and API key of the `elastic` CLI, Elastic's command-line tool, and establishes a default region. After that it invites users and assigns them Serverless project roles, which can be either predefined or custom. For Tomás, this covers the tool configuration, the region and the invitations for both colleagues, each with a role. The plugin is available through "Add to Claude" on its page in the Claude plugin marketplace on claude.com.